An operations analyst at a payments startup set up several groupings of small transactions this morning and now wants a few of them removed. These are TRES Finance rollup rules, which consolidate repetitive sub-transactions into one entry per interval. The tres-rollup-rules skill in the TRES Finance plugin for Claude Code gives Claude a fixed order for deleting them. Claude first lists the rules so that she can identify which ones she means, then confirms the rule IDs with her, and only then runs the mutation:

```graphql
mutation DeleteRollupRules($ruleIds: [Int]!) {
  deleteSubTransactionRollupRules(ruleIds: $ruleIds) {
    results { deletedIds failures { ruleId reason } }
  }
}
```

Claude reports both parts of the result. `deletedIds` holds the rules that were removed, and `failures` gives each remaining `ruleId` with its `reason`. A failure typically means that the rule is already active, since the API deletes only PENDING rules.